From a terminal, one AWS CLI command produces the AWS KMS key for Claude's customer-managed encryption keys (CMEK), provided that the key policy has first been saved as `key-policy.json`. This example uses `us-east-2`, the lowest-latency region, though any AWS commercial region works:

```bash
aws kms create-key \
  --region us-east-2 \
  --description "Anthropic CMEK" \
  --key-usage ENCRYPT_DECRYPT \
  --policy file://key-policy.json
```

Whoever adds the key in Claude needs its ARN, which appears in the command's output as `KeyMetadata.Arn`.